Macrobond Assist, the Claude marketplace plugin for licensed macroeconomic time series, provides Claude with 12 tools. Its listing names them as follows:

```
fetch_all_vintages
fetch_entities
fetch_nth_release
fetch_observation_history
fetch_series
fetch_vintage_series
get_attribute_information
get_instructions
get_revision_info
list_attribute_values
search_entities
suggest_search_phrase
```

Half of the names begin with `fetch_` and three begin with `get_`, while the prefixes `list_`, `search_` and `suggest_` each appear once.